Macro briefs, release context and comparative currency research are the tasks for which the FXMacroData plugin in the Claude marketplace offers a dedicated skill. Its research covers four subjects, namely macro releases, currency drivers, policy curves and positioning, and it pairs FXMacroData tools with explicit source evidence. The name of this skill is macro-evidence.